**Got `slack_channel_set_up_settings_refused` from the Claude Tag API. What now?**

One of the settings in your Slack channel setup request was rejected, and the response has status `400`. The message follows the pattern `settings.{setting}: {reason}`, where the braces mark parts that vary. For example:

```text
settings.model: must be a model the organization is offered
```

The channel itself stays set up, but with nothing stored, so none of the settings you sent were saved. Correct the setting that the message names. Then either change the channel's settings, using the ID in `error.details.slack_channel_id`, or send the setup request again.

The Claude Tag API is a beta for Claude Enterprise organizations only, and requests need the header `anthropic-beta: experimental-claude-tag-2026-10-21`.